**Q: `directory` shows up as an available `source` value, so I can list Anthropic's catalog by filtering on it, correct?**

No. In the Anthropic Terraform provider's `anthropic_beta_plugin_marketplaces` data source, `directory` stands for Anthropic's own catalog and does appear among the available values of the `source` argument, but it is never listed by this data source.

The other values select plugin marketplaces by where their Plugins come from. `manual` matches marketplaces whose Plugins are uploaded, while `github`, `gitlab` and `public_git` match marketplaces synchronized from a Git repository. For example, this returns only those with source `gitlab`:

```hcl
data "anthropic_beta_plugin_marketplaces" "gitlab" {
  source = "gitlab"
}
```